`memory_sync_deletions` (TypeScript `memorySyncDeletions`, Go `MemorySyncDeletions`) is the `EnvironmentWorker` option that decides whether a memory file deleted locally by the agent is also deleted from its memory store, in self-hosted Claude Managed Agents sandboxes (beta). It has no effect on uploads or downloads. With the default, `"enabled"` (Go: `environments.MemorySyncDeletionsEnabled`), the memory is deleted once a later sync confirms the file is still absent. With `"disabled"` (Go: `environments.MemorySyncDeletionsDisabled`), the worker never deletes from the store.